A mobile studio uses the Claude API to label app-store reviews as crash reports or not. The classifier scores 91% accuracy, and the developer is ready to celebrate. Of the 1,000 test reviews, 900 are not crash reports.

A class-balance check changes the reading. For a classification-style eval, look at how the labels are distributed, then report the majority-class baseline (the score from always guessing the most common label) alongside the model scores. Here that baseline is 90%, one point below the classifier.

Because both positives and negatives exist, precision, recall and specificity are preferred to accuracy alone. Precision is the share of flagged reviews that are real crash reports, recall is the share of real crash reports that get flagged, and specificity is the share of ordinary reviews correctly left unflagged.